**Questions and answers: starting a Claude artifact and getting it to readers**

*Must I begin by describing the work in a chat?*
No. An artifact, the doc, deck or other work that Claude builds on its own shareable page, can also be started from the Artifacts page in the sidebar. Pick the kind you want under Make something new.

*My whole company should see it. Is there a single setting for that?*
On Team and Enterprise plans, yes: you can share with everyone in your organization. Review the contents beforehand, because access is not limited to the people you send the link to. Anyone in the organization can open it. For a small audience, share with only those individuals.

*What if the reader works in another application?*
Export a file. The Export command is in two places, under Share and in the artifact's title menu. Use it when the work has to leave Claude, and choose the format that the destination needs.

*Which formats go with which kind?*
Examples include:

- Deck: PowerPoint or Google Slides
- Doc: Word or Google Docs
- Sheet: Excel or CSV
- Whiteboard: PNG
- Animation: MP4

*How do I choose between sharing and exporting?*
Sharing keeps everyone on the same page hosted by Claude, where they see the artifact and its comments, and people you invite need a Claude account. Exporting produces a file for use somewhere else, such as a CSV of a sheet for another program.